**Q: We've been running this agent stack for a long time, and I suspect parts of our prompts were written with earlier models in mind. While we consolidate subagents with the single-agent-loop skill, what would surface those?**

The command for that is `/claude-api prompt-audit`. According to the single-agent-loop skill, part of Anthropic's single-agent-loop-kit repository, it finds instructions written for older models. It is one of six commands that the skill's steps hand work to when a command handles it better than the skill's own step files. Its job is distinct from that of `/claude-api hillclimb`, which the skill describes as tuning a prompt, skill or tool description against an eval.